**Q: Before any results go in, what does a SOX workpaper need to say about the control and the planned test?**

The audit-support skill in Anthropic's finance plugin covers this in the first two of its five workpaper parts. Control identification lists the control number or ID and a description of what is done, by whom and how often. It also gives the control type (manual, automated or IT-dependent manual), the control frequency, and the risk and assertion that the control addresses.

Test design has four items: the test objective, meaning what the tester is trying to determine; step-by-step test procedures; the expected evidence, meaning what the tester expects to see if the control is effective; and the sample selection methodology with its rationale.